The Gainsight (Customer Communities) plugin, which brings a Gainsight Customer Community into reach of Claude, lists six analytics tools whose names start with `analytics_`. They are `analytics_audience`, `analytics_community_health`, `analytics_content_performance`, `analytics_individual_user_profile`, `analytics_product_ideas` and `analytics_user_trends`. No other prefix group among the plugin's 13 listed tools has as many members.